**Can the same JWT be exchanged twice?**

*My identity provider's JWT hasn't expired, so I expected to trade it for a Claude API token as often as I like. The second try failed. What's going on?*

Being unexpired isn't enough. In Workload Identity Federation, an identity token that includes a `jti` claim is single-use by default. Every exchange for an Anthropic access token needs a JWT that has never been exchanged, and sending the same one again is rejected.

You can confirm the cause in the Claude Console. Open the authentication history page at `platform.claude.com/keys/workload-identity?tab=history` and look for the failure reason `jti_reused`. If it appears, supply a new JWT for the next exchange.